Connected tools, like Asana, Google Calendar or Slack, can be used inside a Claude artifact on a paid plan: the artifact can read from them and make changes in them. Each person connects their own tools, even when the artifact is shared, and live data comes through that person's connections, not the creator's. One caution applies before sharing. Any data Claude copied into the artifact from the creator's tools is visible to anyone who can open it, so the creator should check it first.